A backend engineer at a legal research vendor has a prototype that runs only on her laptop. Before rebuilding it for lawyers who use the Claude for Legal plugins, she needs to know how it should be hosted and how users should sign in.

The CONNECTORS.md guide in Anthropic's anthropics/claude-for-legal repository lists what makes a good legal MCP connector, the server that exposes a vendor's system to Claude as tools. Its first item settles her question on three points. The connector is a remote MCP server reached over HTTPS. Authentication uses either OAuth or an API key. The transport is either streamable HTTP or SSE (server-sent events).

Her laptop prototype doesn't fit that description yet. She would deploy it as a remote HTTPS server, pick one of the two authentication methods and support one of the two transports.